**A `404` when reading the IP allowlist**

When a call to `GET /v1/organizations/ip_allowlist` on the Claude API comes back with `404`, two causes tied to the beta status of the IP Allowlist API are worth checking. One is that the organization making the request is not enabled for this beta. The other is that the request lacks the beta header that every call to this endpoint needs. That header is `anthropic-beta`, and the value it must include is `admin-ip-allowlist-2026-10-22`.